After three trial sessions per option, an engineer on a property-listing writer reports that one way of retaining repeated context is 3% cheaper. The team is ready to rebuild around it.

A gap that small is not a clear effect. Anthropic's own prompt caching measurements on Claude Sonnet 5.5 (September 2026, three runs per cell) show why. They compared the plain 5-minute cache with keep-alive sessions, which send extra requests during pauses to refresh that cache. With no pauses, a keep-alive session sends nothing extra and so matches the 5-minute setting. Even so, the two differed by as much as 23% within a single run.

To reduce between-session noise, Anthropic re-billed each session's own tokens at the other setting's prices. The engineer can do likewise: take token counts from each response's `usage` fields and price them under both cache settings.